**Memory across sessions with your own workers on self-hosted Claude Managed Agents**

*We host the Managed Agents server and also run our own workers rather than the bundled ones. I'd like the agent to remember things from one session to the next. Is there anything the workers need for that?*

There is one requirement to add. Workers are the processes that run an agent's tools, such as `bash`, for an environment. If you run them yourself against a self-hosted Claude Managed Agents server, give them a writable directory at `/mnt/memory`. This matches how memory stores are set up in self-hosted sandboxes. For examples of the memory feature itself, use the hosted service's guide to agent memory, and make `/mnt/memory` writable wherever your workers run.